**Line by line: a Python request to Claude Sonnet 5.5 that skips up-front thinking**

The script below uses the Anthropic Python SDK and the Claude Messages API to name the language of a short message. Thinking, the reasoning that Claude does before answering, is switched off for the call.

```python
client = anthropic.Anthropic()

prompt = (
    "Name the language of this message. Reply with the "
    "language only: Où est ma commande ?"
)

response = client.messages.create(
    model="claude-sonnet-5-5",
    max_tokens=1024,
    thinking={"type": "between_tools"},
    messages=[{"role": "user", "content": prompt}],
)

for block in response.content:
    if block.type == "text":
        print(block.text)
```

**The `model` and `thinking` arguments are a pair.** The Messages API has two thinking-off values, `"disabled"` and `"between_tools"`, and a model accepts at most one. For `claude-sonnet-5-5` the value is `"between_tools"`, and it works only at `high` effort or lower.

**The `thinking` dictionary has one key.** With either value set, `thinking` takes no field besides `type`.

**No tools are passed.** That detail decides the shape of the response: Claude Sonnet 5.5 returns only text when a `"between_tools"` request includes no tools.

**The loop filters on `block.type`.** `"between_tools"` stops the thinking that comes before the answer, but Claude Sonnet 5.5 still delivers progress updates as thinking blocks. Printing only the blocks whose type is `"text"` leaves any such blocks out of the output if the request later gains tools.

Running the script on Claude Haiku 5.5 takes two edits: `model="claude-haiku-5-5"` and `thinking={"type": "disabled"}`. The `high` effort ceiling applies there as well.